A real estate listings site sends property photos to Claude, along with tool definitions and a long style guide that is cached across calls. The overnight backlog is expensive, but the team assumes the cheaper bulk route handles only plain text prompts, so they keep a slow loop of live calls.

Their assumption is wrong. The Message Batches API, which runs Messages API requests asynchronously at 50% of standard prices, supports most Messages API features, including vision (image input), tools and prompt caching. In Python, each request's parameters go in `MessageCreateParamsNonStreaming`, and a shared `system` text block can carry `"cache_control": {"type": "ephemeral"}` to cache the style guide. Support has exceptions: a batch request can't set `stream`, `speed`, `fallbacks` or `max_tokens: 0`, and it can't use async tools (the wait tool, or `status` on a `tool_result`).